Marta runs a small bakery supply shop and wants to see which ads are already working for other sellers before she writes her own. She worries that a tool connected to Claude might change something while she explores, and she doesn't want to pay before trying it.

Hermoso Ad Research, a plugin listed in the Claude marketplace, fits both concerns. It is built for researching the ads and posts already working in any market, so her niche is within its stated scope. The plugin is read-only: it looks things up rather than changing them. To use it, Marta needs a Hermoso account, and that account is free to start.